**How an MCP client learns which authorization server to use**

Before a Model Context Protocol (MCP) client can get an access token for a protected server over HTTP, it needs to know where tokens come from. It asks the MCP server itself for a document that lists the authorization servers and supported scopes, and that contains the server's URL and issuer. That document is called Protected Resource Metadata, or PRM, and the specification behind it is RFC 9728. A client may refuse to start the flow if the authorization server's `issuer` doesn't match the PRM document.